**The `system` role versus the `user` role: priority**

In the Claude Messages API, the `system` role marks a message as coming from the application operator, whereas the `user` role marks it as coming from the end user. On models that support mid-conversation system messages, such as Claude Opus 5.6, Claude follows instructions in either, but system instructions take precedence when the two conflict. A `role: "system"` message appended to `messages` therefore suits operator-level facts and constraints that should survive a contrary user request, and it avoids the prompt cache miss caused by editing the top-level `system` field.